CVE-2026-2796 is the identifier of one of the vulnerabilities that Claude found in Firefox, according to Anthropic. Claude also wrote an exploit for it. Anthropic examined in depth how Claude did so in "Reverse engineering Claude's CVE-2026-2796 exploit," an article dated March 6, 2026.